**What the Vapi plugin contains**

The Vapi plugin for Claude, used to build, test and manage Vapi voice AI agents, has two components. One is the Vapi connector, through which calls can be placed. The other is a collection of skills, which give Claude instructions. According to the plugin's Claude marketplace listing, the skills cover nine areas: assistants, prompts, tools, calls, squads, phone numbers, webhooks, structured outputs and simulations.